When a project needs reliable knowledge reaching to Oct 2026, Claude Mythos 5 stops short, since its reliable knowledge cutoff is Jan 2026. Two models reach that later date while keeping the same 1M context, 128K max output and always-on adaptive thinking. Their Claude API default effort is `medium` and not `high`. They are Claude Sonnet 5.6, at $2 / $10 per MTok (input / output), and Claude Opus 5.6, at $4 / $20.